`initial_events` on the session create request in Claude Managed Agents (beta) can hold a single `user.define_outcome` event, the event that gives a session its target result and grading rubric. Passing it there creates the session and starts work toward the outcome in one call. The field is named `initialEvents` in the Java and PHP SDKs and `InitialEvents` in the C# and Go SDKs.